The advisor tool (beta) in the Claude API pairs an executor model, which runs the agent loop, with a higher-intelligence advisor model that the executor can consult mid-generation. Anthropic's May 13, 2026 guide to computer and browser use with Claude points out a non-obvious limit: the advisor runs without tools and without context management. It cannot click or browse on the developer's behalf, and the only thing it returns is text advice.